**Q: Our Claude traffic runs through Claude Models on Google Cloud (Anthropic managed). Should our limits script still point at `https://api.anthropic.com` with an Admin API key?**

No. On Claude Models on Google Cloud (Anthropic managed), send Rate Limits API requests to the platform's own base URL and authenticate with the platform's credentials. They take the place of `https://api.anthropic.com` and the Admin API key.

Also check what the script does. The Rate Limits API can both read limits and set or clear workspace limits, but the endpoints you can call on this platform are the ones that read limits. A script that lists the configured limits, for instance to keep a gateway in sync, fits that scope.